**Routing agency traffic through a proxy**

An agency that sends workstation traffic through a proxy, perhaps one that performs TLS inspection, should test that inspection in its own environment before rolling out Claude for Government, although it is expected to work. Commands in the Cowork sandbox virtual machine connect directly wherever proxy settings do not reach it, Linux being an example, and certain other traffic skips the proxy. Beyond those cases, Claude Desktop uses the operating system's proxy settings, PAC URLs included.